On a laptop, the new quiz-generator feature for a pub-trivia company runs fine. Deployed to the production server, the same PHP file dies before any text from Claude appears, with the message `Unknown named parameter $model`.

That error identifies the installed version of the Anthropic PHP SDK. Releases v0.4.0 and earlier accepted a single `$params` array, so they have no parameter called `$model` to match. A streaming call written with named parameters, like this one, requires v0.5.0 or newer:

```php
$stream = $client->messages->createStream(
    model: 'claude-opus-5-6',
    maxTokens: 64000,
    messages: [
        ['role' => 'user', 'content' => 'Write ten geography questions'],
    ],
);
```

The code is correct and the server's SDK is too old. Upgrading it with `composer require "anthropic-ai/sdk"` lets the call run as written.